**Q: I've seen the short iframe snippet for embedding a Zoom SDK page. Is there a fuller example with sizing, and does it grant anything extra?**

There is. The basic iframe embedding example in the Web SDK Embedding guide of the partner-built Zoom plugin for Claude (in Anthropic's knowledge-work-plugins repository) goes on the parent page and looks like this:

```html
<iframe
  id="zoom-frame"
  src="https://your-app.com/meeting-page"
  allow="camera; microphone; display-capture; autoplay; clipboard-write"
  sandbox="allow-scripts allow-same-origin allow-forms allow-popups"
  style="width: 100%; height: 600px; border: none;"
></iframe>
```

Compared with the guide's minimal configuration, which allows only `camera; microphone; display-capture` and sandboxes with `allow-scripts allow-same-origin allow-forms`, this version adds `autoplay` and `clipboard-write` to `allow` and adds `allow-popups` to `sandbox`. The frame is styled at 100% width and 600px height, with no border.